A board member at an aid organization is drafting a risk list for a new AI trial, and every line so far describes a way the trial could fail. A colleague asks what happens if it succeeds.

Kristy Crabtree, Global Lead of Technology for Programs at the International Rescue Committee (IRC), raised that point when discussing the IRC's Burkina Faso pilot, in which health dashboards were built with Claude. She told Anthropic: "We have traditionally always been worried about what if something doesn't work out. Now we have to worry about what if something does work." In her account, AI adoption will spread organically, which is what an organization wants, but it also brings up new governance questions. She said the IRC is addressing those questions at two levels, centrally and within its local programs.